A loop that never ends is holding up a coffee roaster's weekly report. The job fetches Claude Enterprise security results again and again, waiting for the remarks that administrators typed when signing off on controls, and the remarks never arrive.

The job calls the Compliance API Security posture endpoint, `GET /v1/compliance/organizations/{organization_id}/security_posture`, and waits for `comments_status` to become `available`. That value exists in the schema, where it means that comments were read and a `null` `comment` is either absent or saved moments ago. The endpoint, however, returns no comments. Every `comment` is `null`, and `comments_status` is `not_enabled` or `not_permitted`.

Remove the loop and build the report without the remarks. The report should not print "no comment" either: an attestation (an administrator's sign-off on a control) can carry a comment that the Security posture page shows while the API response leaves it `null`.